Typing a model ID by hand in a dozen files led to one misspelling in a Ruby service that drafts pub quiz rounds. Its maintainer would prefer to reference a name defined by the library.

The Claude Ruby SDK can name the model with a constant. For Claude Opus 5.6 it is `Anthropic::Model::CLAUDE_OPUS_5_6`, and it goes in the `model:` argument. That holds for a request using structured outputs, the stable Claude Platform feature in which a schema defines the form of the reply:

```ruby
class Output < Anthropic::BaseModel
  required :question, String
  required :answer, String
end

message = client.messages.create(
  model: Anthropic::Model::CLAUDE_OPUS_5_6,
  max_tokens: 1024,
  messages: [{ role: "user", content: "Write one geography quiz question" }],
  output_config: { format: Output }
)
```

Claude Opus 5.6 is on the list of models that support structured outputs. The constant selects the model, `output_config` carries the `Output` class, and `message.parsed_output` returns the typed question and answer.